# Asking users for configuration in a Claude Code plugin

Many Claude Code plugins need values that only the user knows, such as the address of a team service or a token for it. The plugin lists these values under `userConfig`, a key in its manifest, `.claude-plugin/plugin.json`. Claude Code then collects them through a configuration dialog, which spares users from editing `settings.json` by hand.

Every entry under `userConfig` is an option. In the dialog, the option's `title` serves as the label, and its `description` is displayed under that label. The following manifest declares two required string options, an endpoint and a token:

```json
{
  "name": "my-plugin",
  "userConfig": {
    "api_url": {
      "type": "string",
      "title": "API URL",
      "required": true,
      "description": "Base URL of your team's API"
    },
    "api_token": {
      "type": "string",
      "title": "API token",
      "required": true,
      "description": "Token for your team's API",
      "sensitive": true
    }
  }
}
```

A user of this plugin sees a field labeled "API URL" with "Base URL of your team's API" beneath it, and a second field labeled "API token".

The second option carries `"sensitive": true`, the setting intended for tokens and passwords. It has two effects. The dialog masks what the user types, and the value is saved in Claude Code's credential store instead of in `settings.json`.

Users are not limited to the moments when Claude Code opens the dialog on its own. Running `/plugin configure <plugin>@<marketplace>` in a session brings up the same dialog whenever they want it. For a plugin named `my-plugin` from a marketplace named `my-marketplace`, the command is `/plugin configure my-plugin@my-marketplace`.